Researchers who hope to study an experimental or nonpublic Claude model should know where such access sits. Anthropic reserves non-standard or nonpublic model access for a very limited number of pre-deployment testing partnerships. Being approved for free scientific research credits does not lead there, because those partnerships are separate from the credit award. The credits, which come from the AI for Science Program, cover the standard model suite and nothing experimental or non-public.